"Where is the cabin air filter?" needs little thought, while "it stalls when warm and the idle hunts" needs a lot. A car repair assistant's Go backend guesses which kind of question it has by counting words, and the guess is often wrong.

The Claude API can make that decision itself. With adaptive thinking, Claude decides dynamically when to think and how much. It is the recommended mode for Claude 4.6+ models: Fable and Mythos 5, 5.1 and 5.2, Opus 4.6 and later, and Sonnet 4.6 and later. In the Anthropic Go SDK, every request can carry the same setting in `anthropic.MessageNewParams`:

```go
adaptive := anthropic.ThinkingConfigAdaptiveParam{Display: anthropic.ThinkingConfigAdaptiveDisplaySummarized}
// in anthropic.MessageNewParams:
Thinking: anthropic.ThinkingConfigParamUnion{OfAdaptive: &adaptive},
```

To steer the balance between cost and quality, the developer combines adaptive thinking with the `effort` parameter, which in Go is `Effort` under `OutputConfig`.